**Is there anything to switch on before a Claude Code subagent can inherit the conversation?**

Passing an entire conversation, prompt cache included, to a new subagent does not have to be enabled first in Claude Code, because the capability is active by default. The feature in question is subagent forking. It takes effect when a subagent is launched as a fork, which is written like this:

```
subagent_type: "fork"
```